# Decision guide: narrowing or widening a List Workspaces request

The List Workspaces endpoint of the Claude API has four query parameters that change which Workspaces come back. Two of them narrow the list, and two widen it.

| Your situation | Parameter | Limit or default |
|---|---|---|
| You already know the Workspace IDs | `ids[]` | At most 100 IDs |
| You know the attached user profiles | `user_profile_ids[]` | At most 10 IDs |
| You need archived Workspaces too | `include_archived` | Boolean, default false |
| You need the organization's default Workspace | `include_default` | Boolean, default false |

**When you hold Workspace IDs,** use `ids[]`. Only Workspaces with those IDs are returned. Any ID the caller can't list is dropped from the results, and the two include flags keep working as usual, so an archived or default Workspace in the list needs its flag set to true.

**When you start from a user profile,** use `user_profile_ids[]` with profile IDs of the form `uprof_...`. A Workspace matches if one of those profiles is attached to it. This filter restricts pagination: `before_id`, the cursor that returns the page immediately before an object, isn't accepted with it. Page forward with `after_id`, which returns the page immediately after an object.

**When you are building a complete inventory,** skip both filters and set both booleans to true. A plain request to `GET /v1/organizations/workspaces` leaves out archived Workspaces and leaves out the default Workspace.